Experimental extensions to the Model Context Protocol (MCP) follow ground rules about sponsorship and labeling. Each one needs an association with a Working Group or an Interest Group. A repository that uses the `experimental-ext-` prefix has to make its experimental status clear, and the README is one example of a place to do that. Packages published from such a repository also need names that indicate they are experimental.